**Telling Update Work Item errors apart**

*I normally branch on HTTP status. Is that enough for the call that updates work item metadata?*

Status alone won't separate them. The three errors specific to the Claude API's beta Update Work Item endpoint (`POST /v1/environments/{environment_id}/work/{work_id}`) all use HTTP status 400:

- `claude_code_key_creator_not_member`
- `invalid_metadata`
- `organization_on_hold`

Each code is the value of `error.details.error_code` in the response body, so branch on that field. For `invalid_metadata`, the cause is too many keys, an overlong key or value, or a reserved key, and the message names each problem.

Keep a fallback branch as well. Like any method of the API, this endpoint can also return the general HTTP errors in addition to these three codes.